A publicly trusted root can't serve as the certificate authority (CA) for an MCP tunnel in Claude Enterprise. Anthropic refuses it. When you bring your own certificates, the type requirement asks for a root that is both private and self-signed, and a publicly trusted root is one of the two kinds of CA that miss it. The other kind is an intermediate CA.